`GET /v1/compliance/apps/sessions/remote` is the List remote sessions endpoint of Anthropic's Compliance API. A remote session is a Cowork session that runs in an Anthropic-managed cloud environment, and a call to this endpoint lists such sessions across the organizations that the calling key may read. The request takes two headers: `anthropic-version`, a string, and `x-api-key`, an optional string.

```http
GET /v1/compliance/apps/sessions/remote
anthropic-version: <version>
x-api-key: <key>
```